**What args does `handle_item()` need inside a per-session container?**

None, provided the environment variables are forwarded. `EnvironmentWorker.handle_item()` services one already-claimed work item for a self-hosted Claude Managed Agents environment. It takes its IDs from `ANTHROPIC_SESSION_ID`, `ANTHROPIC_WORK_ID` and `ANTHROPIC_ENVIRONMENT_ID`, and reads the per-session secret, the credential for that session and its memory stores, from `ANTHROPIC_WORK_SECRET`. In Python, with an `AsyncAnthropic` client:

```python
await EnvironmentWorker(client, workdir="/workspace").handle_item()
```

To supply the secret directly, pass `work_secret=` in Python, `workSecret` in TypeScript or `WorkSecret` in Go. Running on the secret alone, without the environment key, requires Python SDK 1.5.0, TypeScript SDK 0.125.0 or Go SDK 1.72.0 or later.